# Walkthrough: A Task's Path Through Notion's Agent Orchestration

Notion, the collaborative AI workspace, built its agent orchestration on Claude Managed Agents, a suite of Anthropic APIs for cloud-hosted agents. It lets teams hand off real work, whether code or client deliverables, from the task boards they use. The path below follows an engineering prototype as Anthropic's case study of Notion describes it.

1. **Capture the request.** A product manager records a meeting note, and Notion transcribes it into action items.
2. **Queue the task.** The team creates a task and moves it to "ready to start." Notion then invokes a Claude session.
3. **Gather context.** Claude picks up what it needs from connected pages, design systems, API docs and product requirements documents.
4. **Do the work.** For the prototype, Claude writes the code.
5. **Review.** Results are routed to the right people for review.
6. **Feed lessons back.** Completed work flows into Notion's shared skills database. Claude identifies lessons from finished tasks and updates the skills that later sessions draw from. The case study says this is how agent performance improves over time without manual maintenance.

A non-technical team gets a different output at step 4. For those teams Claude generates client deliverables such as presentations, brand strategy decks and sample websites. Artifact creation covers several formats, including code, PowerPoints, PDFs and websites.

Tasks do not have to run one after another. A single task board can be used to start 30+ concurrent agent tasks.